Three error messages from Claude in Microsoft Foundry share one check: `Invalid model parameter`, `Model not found` and `Deployment not found`. For each, compare the string your request sends with the name of your deployment. A Claude Opus 5.6 deployment left at its default is named `claude-opus-5-6`, the same as the model ID, while one created as `support-bot` has to be called `support-bot`. The field that holds this deployment name is `model`, written `Model` in the C# and Go SDKs.